To read a Workspace through the Anthropic Terraform provider's `anthropic_beta_workspace` data source, only the Workspace's ID must be supplied, as the String argument `workspace_id`:

```hcl
data "anthropic_beta_workspace" "example" {
  workspace_id = "<ID of the Workspace>"
}
```

Extra values for the `anthropic-beta` header can also be given. They are sent on top of whatever the provider already lists in its `betas`, and they go in the data source's single optional argument, a List of String that is also called `betas`.